**Writing the runbook for staging and production**

A travel-itinerary startup keeps staging and production in separate Google Cloud projects. The developer writing the team's runbook needs to know which parts of connecting Claude happen once and which come up again for the second project.

Account setup for Claude Models on Google Cloud (Anthropic managed) runs in four steps:

1. Subscribe in Google Cloud Marketplace.
2. Enable the services on the project (`claude.googleapis.com` and `anthropic-managed-claude.cloudpartnerservices.goog`).
3. Set up the Anthropic organization.
4. Open the Claude Console.

For staging, the first project, she follows all four. For production, she repeats the steps inside that project but begins at step 2. Her runbook entry for any added project therefore skips the Marketplace subscription and covers enabling the services, setting up the Anthropic organization and opening the Claude Console.